Before enforcing anything, an engineer on a supply-chain planning agent wants a quiet week: ship on Claude Fable 5.2, log which requests alter earlier messages, and fix them later.

That plan relies on the record-only mode of preserved thinking, where `prefix_mismatch_behavior` is left unset and a failed check is listed as `thinking_mismatch_allowed`. The check in question is the prefix check, which confirms that the conversation before a replayed `thinking` block is unchanged. Record-only mode is not available on Claude Fable 5.2 or Claude Mythos 5.2. Both models enforce the check on every account, whereas on Claude Fable 5.1 a 400 is possible but not certain.

An edited history on either model is a 400 unless the request sets `prefix_mismatch_behavior` to `"drop_block"`. For the trial week, the engineer can set `"drop_block"`, accepting that mismatched blocks are dropped.